`get_meeting_assets`, the read-only Zoom MCP tool that retrieves a meeting's summary, recording, whiteboards, Zoom Docs and related artifacts, carries guidance about how its target meeting is chosen. The Zoom plugin's tool reference reports that the tool's description strongly prefers explicit user selection when a meeting is being picked from search results. The chosen meeting is then identified to the tool through its required `meetingId` parameter.